**When Zoom Meeting SDK initialization or authentication fails**

A React Native app whose Zoom Meeting SDK initialization or authentication has failed should not simply try again with the same token. The advised order is to stop, rotate the token, and only then retry. This warning accompanies the recommended lifecycle workflow, where `initSDK` receives a `jwtToken`, in the partner-built Zoom plugin for Claude, which is published in the anthropics/knowledge-work-plugins repository on GitHub.